A buy-side analyst has asked Claude for a one-page company profile. All the raw figures have been fetched, and she wonders whether margins and growth rates get worked out piecemeal as data arrives or all at once.

The tear-sheet skill, part of the partner-built S&P Global plugin in Anthropic's anthropics/financial-services GitHub repository, settles this in Step 3b. Once data collection is complete and the intermediate files (the text and CSV files in `/tmp/tear-sheet/` that hold the retrieved data) are written, Claude is told to read all of them back into context. It then computes every derived metric in a single dedicated pass.

That pass is calculation-only. No new MCP queries go out to the S&P Global tools during it, so every margin, growth rate and ratio is built from data already saved to disk.